**Q: We just got the claude-tag-oncall plugin and I'm not an admin. Am I right that I can still do the team setup myself?**

Yes. Anyone can run the `oncall-init` skill, and the place to run it is your team's public oncall / monitoring channel, the standing Slack channel where your alerts land. It verifies which tools Claude can reach, learns how your team runs oncall, and shows you what it found so you can confirm it. The confirmed findings are saved as your team's section of the oncall memory (shared notes that every channel in the workspace reuses), plus a short note for that channel. Setup is a one-time job; when things change, you re-run `oncall-init` to update it.